**Forwarding layer: definition and obligations under preserved thinking**

A forwarding layer is any library, proxy or gateway that carries a caller's request to the Claude API. Preserved thinking checks that the conversation before a replayed `thinking` block is unchanged, so each rewrite the layer performs is a history edit, and one its users cannot see or fix. The layer has three obligations: forward the caller's `anthropic-beta` values unchanged, forward `thinking.block_binding` unchanged, and return the response's `input_transformations` field, which reports dropped blocks, to the caller.